Claude Admin (`roles/claude.admin`) is the predefined IAM role in Claude Models on Google Cloud (Anthropic managed) that extends beyond workspace resources. It includes all that `roles/claude.user` allows, such as sending messages and managing files, and it adds the permissions that are checked on your Anthropic organization. Those permissions matter for organization-level routes, which act on the Anthropic organization as a whole instead of on a single workspace. The role is granted on the Google Cloud project.